**MCP stdio transport**

The stdio transport is one of the two transport mechanisms that the Model Context Protocol (MCP) supports, the other being Streamable HTTP. A transport is the channel that carries messages between an MCP client and an MCP server. Stdio carries them over standard input and output streams, so two local processes on the same machine communicate directly. No network overhead is involved, which gives the stdio transport optimal performance.